Rosa runs a four-truck heating and cooling company and has forty applications for one technician job. She is tired and wants to be told who to pick. The hiring-screener skill in Anthropic's small-business plugin, kept in the GitHub repository anthropics/knowledge-work-plugins, tells Claude not to make that call. Its gotchas file lists "deciding the hire" as a failure mode and gives this line as the bad example:

```
"Marcus is your hire."
```

Claude is told instead to present the candidates ranked by the rubric, the set of weighted scoring criteria for the role, with evidence for each score. The file's reason is that the owner has context no resume carries: a reference they trust, how the person fits the crew, and what happened in the interview room. Presenting a ranking as a decision takes that away from Rosa and puts the responsibility somewhere it does not belong.